Counsel for a manufacturer's sourcing group handles only supplier deals. She tells the setup interview that her team buys and never sells, and asks what happens to the other half of the configuration.

When a user picks one side, the cold-start-interview skill in Anthropic's Commercial Counsel plugin (`commercial-legal`, in anthropics/claude-for-legal) records it at the top of `## Playbook`, the section holding the team's contract positions. Hers reads `**Active side:** purchasing`; a vendor's would read `**Active side:** sales`. Her Part 2 answers go under `### Purchasing-side playbook`, while `### Sales-side playbook` keeps this pointer:

```
*[Not configured — run /commercial-legal:cold-start-interview --side <side> to build it]*
```

The questions follow her side's voice too. She is asked "what's the cap we accept from vendors", where a sales-side user would hear "what's the cap we offer".